With `stream=True` on `client.messages.create()`, the Claude API Python SDK returns a raw event iterator and accumulates no final message. Code written this way has to find the reason the response stopped, and the tokens it used, among the events themselves. Both `stop_reason` and usage are delivered by the same event type, the one for message-level updates: `message_delta`.

```python
for event in client.messages.create(
    model="claude-opus-5-6",
    max_tokens=64000,
    messages=[{"role": "user", "content": "Summarize the plot of Hamlet"}],
    stream=True,
):
    if event.type == "message_delta":
        print(event)  # contains stop_reason and usage
```